**One line to see whether a call wrote or read the cache (Python)**

Whether a Claude Messages API call created a prompt cache entry or reused one is visible in its token counts. A value above zero in `cache_creation_input_tokens` indicates a write, a value above zero in `cache_read_input_tokens` indicates a read, and `input_tokens` covers what was not cached, such as a user message following a cached system prompt. With the Anthropic Python SDK, where `response` is the return value of `client.messages.create(...)`, this line prints the whole usage object:

```python
print(response.usage.model_dump_json())
```